Two batched Claude requests can carry exactly the same cached prompt content and still not produce a cache hit. A batch handles its requests concurrently and asynchronously, which rules out any promise that caching will pay off on a particular request. Lower cost and shorter processing time are therefore possible outcomes only. This is why prompt caching in the Message Batches API operates on a best-effort basis.